The 3P updates guide in the internal-comms skill of anthropics/skills prescribes one strict format for a Progress, Plans, Problems report and tells Claude never to use any other:

```
[pick an emoji] [Team Name] (Dates Covered, usually a week)
Progress: [1-3 sentences of content]
Plans: [1-3 sentences of content]
Problems: [1-3 sentences of content]
```

A header line carries the emoji, the team name and the dates covered, and three labeled lines follow. The emoji should be fun and should capture the vibe of the team and the update.